**Briefing for release engineers: the Zoom Windows Meeting SDK deployment checklist**

The partner-built Zoom plugin for Claude, in Anthropic's knowledge-work-plugins GitHub repository, has a deployment checklist for Windows Meeting SDK apps, based on SDK v6.7.2.26830. Its items fall into four areas of work.

**Files to ship.** The SDK DLLs are copied from `\bin` to the app directory, and the Microsoft Visual C++ (VC++) runtime DLLs for the app's architecture are copied as well. The `bin/aomhost` directory is treated according to architecture: x64 and ARM64 builds remove it, and x86 builds place the runtime DLLs in both `bin` and `bin/aomhost`.

**Code signing.** Protected SDK files stay out of the signing process, because re-signing them causes Error 105035. The files in question are `CptControl.exe`, `CptHost.exe`, `CptInstall.exe`, `CptService.exe`, `CptShare.dll`, `zzhost.dll`, `zzplugin.dll` and `aomhost64.exe`.

**Testing.** The app is tested on a clean machine without Visual Studio installed.

**Upgrades.** The upgrade process includes this command, run with administrator privileges before the new version is installed:

```cmd
cptinstall.exe -uninstall
```

This step addresses a known failure. When the share function stops working after an upgrade, the cause is that old CPT components are still registered, and running the uninstall command ahead of the new installation is the fix. The guide says the command ensures that users who had an older package can use the share function normally.